**Q: Rula on Claude: therapy only? How many providers?**

It covers more than therapy. According to Rula's listing on the Claude marketplace, the service is for people looking for therapy and also for those looking for mental health medication-management options. Rula puts the choice at 22,000+ providers and describes them as having diverse backgrounds and specialties. That figure is Rula's own, and it comes with a condition: availability varies by location and insurance. A given person using the Rula Connector in Claude should not assume that all 22,000+ providers are available to them, since their location and their insurance affect the options.